`chain(report, data_processing_steps)` is the prompt-chaining example call in the December 2024 Claude Cookbook notebook "Basic workflows", a Python sample rather than production code:

```python
formatted_result = chain(report, data_processing_steps)
```

`report` is a plain-text Q3 performance summary, and `data_processing_steps` is a list of four prompts run in sequence. They extract the numbers as 'value: metric' lines, convert them to percentages where possible, sort them in descending order by numerical value, and format them as a markdown table with Metric and Value columns. Every prompt includes a short example of the output format it wants.